**Zoom Cobrowse SDK methods**

The API reference of the `zoom-cobrowse-sdk` skill, found at `references/api-reference.md` in the partner-built Zoom plugin for Claude (GitHub repository anthropics/knowledge-work-plugins), covers the methods and interfaces of the Zoom Cobrowse SDK for web co-browsing. The skill's index lists six methods under that reference:

```
ZoomCobrowseSDK.init()
session.start()
session.join()
session.end()
session.on()
session.getSessionInfo()
```

Only `init()` is called on `ZoomCobrowseSDK` itself; the other five belong to `session`.